The `/new-sdk-app` command, from Anthropic's agent-sdk-dev plugin, directs Claude to review the official Claude Agent SDK documentation with the WebFetch tool before it starts. The overview at https://docs.claude.com/en/api/agent-sdk/overview comes first. Next is the reference that matches the user's language: https://docs.claude.com/en/api/agent-sdk/typescript for TypeScript or https://docs.claude.com/en/api/agent-sdk/python for Python. After that, Claude is to read relevant guides mentioned in the overview, such as Streaming vs Single Mode, Permissions, Custom Tools, MCP integration, Subagents and Sessions.